Collecting Medicaid policy PDF links state by state requires a record of which states are finished. In Anthropic's anthropics/healthcare repository, a loop takes the first unchecked `[ ]` row of a table, finds the state's index URL, uses Chrome to scrape the policy-PDF links, saves a fetch-reference source entry named `<state>.json`, and marks the row `[x]`. The table that drives this process, with one state per row, is the "State Medicaid policy scrape — checklist", kept at `state-policy/STATES.md` in the healthcare plugin's fraud-detection skill.